ClickHouse Cloud's Claude Marketplace listing presents real-time analytics as one use of the fully managed analytical database. Under that heading, the listing says that the service ingests millions of rows per second and handles the most heavily concurrent workloads. It adds that both happen "without compromising query speed".